Pinning in Claude lets users keep the connected tools they use most close at hand. Pinned tools can be arranged alongside artifacts and opened with one click from the sidebar and the + menu. Anthropic announced the feature on November 10, 2026 as part of its expanded interactive connectors. Getting started takes two steps: connect a tool from Claude's directory, then open it from the chat or pin it to the sidebar.